A studio that localizes comic books sends Claude a style guide followed by a long glossary of character names. Only the glossary is marked for reuse, and nobody has touched it in weeks. Yet whenever an editor adjusts the style guide, the glossary is processed from scratch.

Prompt caching in the Claude Messages API explains this. The entry written at a `cache_control` block, called a breakpoint, is a hash of the entire prefix ending at that block, not of the block by itself. Since the hash is cumulative, editing the breakpoint block or anything ahead of it yields a different hash on the next request. Putting the stable glossary first keeps style edits out of its prefix:

```json
{
  "model": "claude-opus-5-6",
  "max_tokens": 1024,
  "system": [
    {
      "type": "text",
      "text": "<glossary of character names>",
      "cache_control": { "type": "ephemeral" }
    },
    { "type": "text", "text": "<style guide>" }
  ],
  "messages": [{ "role": "user", "content": "Translate page 4." }]
}
```